Prerequisites and Verification are the two checklist sections in the template of the `/runbook` skill, part of Anthropic's Operations plugin. The Procedure section sits between them.

```markdown
### Prerequisites
- [ ] [Access or permission needed]
- [ ] [Tool or system required]
- [ ] [Data or input needed]

### Verification
- [ ] [How to confirm the task completed successfully]
- [ ] [What to check]
```

Prerequisites lists what the task requires, and Verification lists how to confirm that it succeeded.